**A redaction filter with nothing to redact**

For a car-wash membership app, a developer builds an inventory page of the logins its agent has saved. Worried that tokens might appear on screen, he starts writing a filter to blank them out of API responses.

Claude Models on Google Cloud (Anthropic managed) keeps these logins as credentials in vaults and never returns a credential's secret fields. The filter would find no secret values to remove.

The page can run under `roles/claude.viewer`, using two IAM permissions that the role holds. `vaults.list` authorizes `GET /v1/vaults`, which lists the vaults. `vaults.get` authorizes the remaining reads:

```
GET /v1/vaults/{vault_id}
GET /v1/vaults/{vault_id}/credentials
GET /v1/vaults/{vault_id}/credentials/{credential_id}
```

Listing the credentials inside one vault falls under `vaults.get`, not `vaults.list`. Anyone granted the Viewer role can see which credentials a vault holds, without their secrets.